An operations developer at a property management company wants a database row for each document attached to an agent session, showing which file it was, where it was placed and when. He was about to generate his own record IDs and timestamps.

The response already supplies those values. The Claude API's Add Session Resource endpoint, the beta Managed Agents call `POST /v1/sessions/{session_id}/resources`, returns a `BetaManagedAgentsFileResource` object. An example 200 response looks like this:

```json
{
  "id": "sesrsc_011CZkZBJq5dWxk9fVLNcPht",
  "created_at": "2026-03-15T10:00:00Z",
  "file_id": "file_011CNha8iCJcU1wXNR6q4V8w",
  "mount_path": "/uploads/receipt.pdf",
  "type": "file",
  "updated_at": "2026-03-15T10:00:00Z"
}
```

He can store `id` as the resource's identifier, separate from `file_id`, which names the uploaded file. The `mount_path` field gives the file's path in the container, and `created_at` and `updated_at` give the times.